**Why Claude's Cowork edits appear in the real folder**

When Claude modifies a file during a Cowork session in Claude Desktop on Claude for Government, the edit lands in the user's actual folder on disk. The session's sandbox virtual machine also has the whole folder available, not a chosen subset of it. Both effects follow from attaching a local folder, which Claude Desktop exposes to the sandbox as a filesystem mount.